**Opening step and closing step of synthesize-research, compared**

The synthesize-research skill in the product-management plugin (Anthropic's anthropics/knowledge-work-plugins repository) runs a five-step workflow: gather research inputs, process the research, identify themes and patterns, generate the synthesis, and review and extend. The first and last steps both involve questions to the user, but they serve different ends.

| | Step 1: gather research inputs | Step 5: review and extend |
|---|---|---|
| Timing | Before any processing | After the synthesis is generated |
| What Claude is told to ask | The type of research, the number of sources or participants, any specific question or hypothesis under investigation, and the decisions the research will inform | Whether any findings need more detail or different framing |
| Material involved | Research coming in | Further work on offer |

On the incoming side, the types of research the skill lists are interviews, surveys, usability tests, analytics, support tickets and sales call notes. The material may arrive as pasted text, as uploaded files, or both. Connected tools can add more, provided they are in fact connected: research documents, interview notes and survey results from a knowledge base; support tickets, feature requests and bug reports from a user feedback tool; usage data, funnel metrics and behavioral data from product analytics; and interview recordings, meeting summaries and discussion notes from meeting transcription.

On the outgoing side, Claude is told to offer persona documents, opportunity maps and research presentations, along with follow-up research plans for open questions and a draft of product implications for the roadmap.